**Worked example: a custom `tunnel-client` image on Docker Compose**

A team runs an MCP tunnel for Claude Enterprise on Docker Compose hosts. Its forward proxy intercepts TLS and inspects all connections, and the install uses the team's own certificates with no setup token. In that combination, only the `tunnel-client` image needs the forward proxy's certificate authority (CA). Had the team used a setup token, it would rebuild `tunnel-gateway` as well.

After verifying the published release with cosign, an engineer creates an empty directory and saves the network team's CA certificate there as `forward-proxy-ca.crt`. The file is in PEM format and contains neither a private key nor any other CA.

Beside the certificate goes this Dockerfile:

```dockerfile
# check=skip=InvalidDefaultArgInFrom
ARG IMAGE
FROM ${IMAGE}
COPY --chmod=644 forward-proxy-ca.crt /etc/ssl/certs/forward-proxy-ca.crt
```

The hosts are `linux/amd64`, so the build targets that platform and passes the verified client digest as the base image:

```bash
docker build --platform linux/amd64 --build-arg IMAGE=us-docker.pkg.dev/anthropic-public-registry/images/tunnel-client@<client-digest> \
  -t registry.example.corp/tunnel-client:<chart-version>-1 . &&
  docker push registry.example.corp/tunnel-client:<chart-version>-1
```

Here `registry.example.corp` stands for the team's registry. The tag is the team's choice, and the next build gets a new one.

To make the deployment use the result, the engineer edits `.env` and gives the image as repository and digest:

```bash
TUNNEL_CLIENT_IMAGE=<repository>@<digest>
```

The values are those of the newly pushed image. `PROXY_IMAGE` is the matching variable for `tunnel-gateway` and takes the same form, but this team built no gateway image, so it has nothing new to put there. Last, the engineer signs in to the team's registry on every host.